**I remember "1 hour" from reading about Claude message threads. So I have an hour between turns?**

You have 5 minutes. A message thread (beta, Claude Messages API) expires 5 minutes after its last request, and each response that the API stores starts those 5 minutes over. The hour is a different number: it is the upper bound on deletion, meaning the API deletes the thread no more than 1 hour after its last use.

Even inside the 5 minutes, storage is best-effort, so a continue request can still fail. An expired thread answers with a 404 and `error.details.error_code: "thread_not_found"`. When that happens, send the full conversation from your own copy in a new create request.